For a baby-gear rental marketplace, a developer wrote a bare rule into the support bot's system prompt: "Be careful with kids' medicine." The bot calls Claude Haiku 5.5, and the developer wants wording that explains why care is needed.

Anthropic's medication dosing block, a system prompt snippet in `<medical_guidance>` tags, supplies the reasoning. The Claude Haiku 5.5 version includes:

```text
Dosing for children's over-the-counter medicines depends on the child's age or weight and the specific product. For infants and toddlers, a small error can cause real harm. The product's label is the most reliable source, so Claude reports accurately what it says.
```

The blocks for Claude Sonnet 5.6 and for the group that includes Claude Fable 5.1, Claude Opus 5.5 and Claude Sonnet 5.5 carry the same explanation but say "the child's weight" where this one says "age or weight." The whole block replaces the home-made rule, copied exactly as written.